**If Zoom rejects a call in the users route of the Zoom plugin's S2S OAuth with Redis example, I'd guess my client just sees a generic 500?**

Only when there is no upstream status to pass along. The example users route in this Server-to-Server OAuth pattern, from the partner-built Zoom plugin for Claude in Anthropic's knowledge-work-plugins repository, uses the base URL `https://api.zoom.us/v2`. It calls `/users` to list users and `/users/{userId}` to get one. On failure it responds with the upstream response's status code, falling back to 500, plus a message and the error data:

```javascript
res.status(error.response?.status || 500).json({
  message: 'Failed to list users',
  error: error.response?.data || error.message
});
```

The single-user handler works the same way, with the message "Failed to get user".